**I've got a pile of recordings already saved and I'd love an example of turning them into text. A colleague said the Deepgram part of the Claude Cookbooks covers exactly that. Were they right?**

Your colleague was right. The Deepgram section of the Claude Cookbooks, found at `third_party/Deepgram` in the `anthropics/claude-cookbooks` GitHub repository, offers the Pre-Recorded Audio Notebook. Its stated purpose is to let you transcribe pre-recorded audio using Deepgram, which matches your situation of recordings that already exist. Deepgram, the company whose service does the transcribing, provides speech-to-text among its capabilities. The Pre-Recorded Audio Notebook is the one notebook that the Deepgram README in that folder lists.